`build-zoom-contact-center-app`, the Zoom plugin's reference skill for Zoom Contact Center, has a routing guardrail that hands certain requests to other skills. A user who embeds chat or video widgets on a website is routed to the platform skill `web/SKILL.md`. A user who integrates native Android or iOS SDK binaries goes to `android/SKILL.md` or `ios/SKILL.md`. For Contact Center call-control or queue APIs, Claude is told to chain with the `rest-api` skill.